The Compliance API can be turned on in Claude Console by admins of eligible standalone Claude API and Claude Platform on AWS organizations, but one use of it carries a further requirement. Reading chats, files, and projects through it needs a Claude Enterprise organization. Anthropic stated this condition in the changelog entry announcing that the Compliance API became self-serve and generally available.